A policy editor is open on the screen of a cloud admin at a bicycle-courier firm. Her organization-wide rule shuts out outsiders, and Anthropic needs a way in to the bucket for the dispatch assistant's Claude safety data.

For Enterprise Frontier Safeguards (EFS, in beta) customer-owned storage, she adds one line to the resource control policy (RCP) statement, beside `aws:PrincipalOrgID` in `StringNotEqualsIfExists`:

```json
"Condition": {
  "StringNotEqualsIfExists": {
    "aws:PrincipalOrgID": "o-exampleorgid",
    "aws:PrincipalAccount": "804820989669"
  },
  "BoolIfExists": { "aws:PrincipalIsAWSService": "false" }
}
```

`804820989669` is Anthropic's AWS account. Had her statement already listed accounts under `aws:PrincipalAccount`, she would put the ID into that list and not write a second line. She should know the reach of the edit before saving: every principal in Anthropic's account becomes exempt, across every action and resource that this statement covers.